**Asking Claude for a colors mod**

Claude can write a colors mod, a Claude Code plugin that recolors the Desktop app's Code tab (Claude Code v2.1.324 or later there). Start a local session in the Code tab and describe the colors, for example:

```text
make a mod that makes the app cream in light mode and dark brown in dark mode
```

Claude writes the mod's files, and Claude Code asks questions about those files and about hot reloading, which you answer. The Code tab changes color when the mod loads. To adjust a color later, tell Claude what to change.